A developer of an order-status chatbot has found why Claude Haiku 5.5 loses earlier reasoning: a reminder is injected into a user turn and stripped later. He is about to paste the comparison output into a public forum post.

That output should stay unshared. It comes from `prefix_diff.py`, the script that compares consecutive Claude API request bodies for edits that break preserved thinking, the check tying each `thinking` block on Claude Haiku 5.5 to its original conversation. Its attribution lines quote the changed content:

```text
messages[2] (user) content[1] (text) removed: {"text":"<reminder>Answer in one sentenc...
```

On real captures, such a line can carry conversation text. The alternative is the `--json` output of the replay probe `drop_block_probe.py`, which holds no message content and is safe to share once searched for part of the API key or token.